Gustavo administers two Slack workspaces, one for a retailer's head office and one for its warehouses, both paired with the same Claude organization. He's drawing a chart of which Claude settings sit under which workspace and can't decide where to put the tool connections and their credentials.

They go under the organization. In Claude Tag, the bundles, connectors, and credentials set up for it belong to your organization, not to a Slack workspace. Anthropic stores them on its side.

What Gustavo should draw per workspace and per channel are scopes. Each workspace or channel scope carries its custom instructions, its version setting, and the bundles and access applied there. His chart needs one organization-level box for bundles, connectors, and credentials, with each scope below showing which bundles it applies.